**Q: I wrote one Ruby helper that replies to any Claude Managed Agents tool event with `tool_use_id`. That field works for approvals and for custom tool output alike, right?**

A: No, the two reply events have different shapes. An approval decision is a `user.tool_confirmation`: it identifies the paused tool-use event with `tool_use_id` and carries a `result`. A custom tool's output is a `user.custom_tool_result`: it identifies the `agent.custom_tool_use` event with `custom_tool_use_id` and carries `content`.

```ruby
# decision on a paused call
{type: "user.tool_confirmation", tool_use_id: event.id, result: "deny"}

# output of a custom tool
{type: "user.custom_tool_result", custom_tool_use_id: event.id,
 content: [{type: "text", text: "All 42 tests passed."}]}
```

Both hashes go in the `events:` array of `client.beta.sessions.events.send_`. Before producing a custom tool result, look at the request's `evaluated_permission`: confirm an `ask` ahead of running the tool, and never run or answer a `deny`.